Requests such as "refresh the comps" and "update the deck with Q4 numbers" ask for an existing presentation to be brought up to date with new figures. Claude's Pitch Agent plugin has a component intended for them, covering earnings updates, quarterly refreshes, rebased market data and comp rolls. On the plugin's marketplace listing, it is called `deck-refresh`.